**Giving a subagent an MCP server the main conversation lacks**

A Claude Code subagent sometimes needs tools from an MCP server that isn't available in the main conversation, for example a Playwright server for browser testing. Declare it in the subagent's frontmatter under `mcpServers`. You can spell the server out inline:

```yaml
mcpServers:
  - playwright:
      type: stdio
      command: npx
      args: ["-y", "@playwright/mcp@latest"]
```

The same list also accepts a plain string, which points to a server your session has already configured.